Connor's team at an insurance software vendor already controls every company laptop centrally: Jamf for the Macs, Intune and Group Policy for Windows. He'd rather not build a separate file-copying pipeline just to enforce Claude Code rules.

MDM or OS-level policy is the delivery mechanism for Claude Code managed settings that suits organizations already managing devices with MDM or Group Policy. The form depends on the operating system:

* **macOS**: a configuration profile
* **Windows**: an `HKLM` registry value

Connor delivers either through Jamf, Intune, Group Policy, or a similar tool. Claude Code reads the policy at startup and checks it for changes every 30 minutes. The policy carries the same keys as a `settings.json` file, apart from a few tied to particular sources, so the Claude Code settings reference applies.